**Runbook: handling an incoming Claude Managed Agents webhook in a Go server**

Scope: an HTTP endpoint, written with the Anthropic Go SDK, that receives webhooks from Claude Managed Agents (beta, under `client.Beta`).

1. **Keep the body raw.** Verification works on the raw request body together with the request headers, so hold on to both.

2. **Verify and parse in one call.** The signature is checked against `ANTHROPIC_WEBHOOK_SIGNING_KEY`. This key is a separate setting from `ANTHROPIC_API_KEY`, one of the credentials that `anthropic.NewClient()` resolves from the environment.

```go
event, err := client.Beta.Webhooks.Unwrap(rawBody, r.Header)
if err != nil {
    return err
}
```

3. **Route by kind.** The parsed event names its kind one level down, in `event.Data.Type`, and a `switch` on that field sends each kind to its handler.

```go
switch event.Data.Type {
default:
    fmt.Println("received:", event.Data.Type)
}
```

4. **Pull the session's history when an investigation needs it.** Given a stored session ID, `ListAutoPaging` walks through all of that session's events and loads additional pages without being asked.

```go
iter := client.Beta.Sessions.Events.ListAutoPaging(ctx, session.ID, anthropic.BetaSessionEventListParams{})
for iter.Next() {
    ev := iter.Current()
    fmt.Printf("%s: %s\n", ev.Type, ev.ID)
}
if err := iter.Err(); err != nil {
    return err
}
```

Listed session events expose their kind directly as `Type`, unlike the webhook event in step 3. If the printed history looks shorter than expected, confirm that `iter.Err()` is being read after the loop, since an error during paging shows up there.